A city library's engineer is building a connector in a low-code workflow tool. The form asks which query parameters control paging and which response fields hold the position, for lists from Claude Managed Agents (beta).

Most Managed Agents list endpoints share one cursor scheme. The request side has three query parameters: `limit` for the maximum items per page, `page` for an opaque cursor from an earlier response, and `order` (`asc` or `desc`) where the endpoint supports sorting. The response side has `next_page`, the cursor for the following page, which is `null` when no results remain. A second field, `prev_page`, appears only where backward pagination is supported, currently just `GET /v1/sessions`.

The engineer maps `next_page` into `page` and marks `prev_page` optional. Since the scheme covers most endpoints and not all, each endpoint's reference page is worth checking for its exact fields.